Ahead of a holiday sale, an engineer at an online furniture store needs more throughput for a shopping assistant on Claude Platform on AWS, and finance wants a ceiling on monthly spend. Signed in to the Claude Console as Developer, he can read the rate limits but can't act on them.

Both changes belong to the Admin role. As Admin he can click **Request higher limits** on the **Rate limits** page, and on **Spend limits** he can set monthly limits for the organization and for its workspaces.

Two other areas are Admin-only as well. The **Compliance** page is where the Compliance API is turned on. The **HIPAA compliance** card sits on the Data retention page and is for organizations with an active private offer. He gets the role by selecting **Admin** at sign-in from the AWS Console, provided his IAM policies allow it.